**Q: Any licensed lawyer can handle my US patent question after an FTO triage, right?**

Not according to the `/ip-legal:fto-triage` skill in Anthropic's claude-for-legal ip-legal plugin. Its guidance for non-lawyer users of the freedom-to-operate (FTO) triage says that US patent work requires a registered patent attorney or patent agent, and that not every lawyer is registered. To find someone who is, the skill points to the USPTO Office of Enrollment and Discipline, which maintains a directory.

Outside the United States, the skill tells users to consult the relevant patent office register, giving the EPO and the UK IPO as examples.